**Q: I figured that once I describe a weather tool, Claude calls the weather API by itself. So my backend has nothing to run, right?**

Your backend does the fetching. In the tool use flow for Claude with Amazon Bedrock, Claude only asks for the external data it needs. The third step, data retrieval, belongs to your server: it runs code to fetch the information Claude requested and then sends that data back to Claude. For a weather question, your server calls the weather API, retrieves the live data and returns it. The code you write to do the fetching is the tool function, and you also handle a ToolResult part for the returned data. Claude uses that data to write its final response.